A freelance technical writer spends her days in Claude Code and keeps needing the text of vendor websites. When she copies a page by hand, she gets navigation menus and stray markup mixed in with the paragraphs she wants, and cleaning it up takes longer than the writing.

Firecrawl, a plugin listed in the Claude plugin marketplace, is aimed at this kind of work. It integrates web scraping, crawling and search directly into Claude Code, so she can fetch pages from the tool she already has open. According to its marketplace listing, Firecrawl turns any website into clean, LLM-ready markdown or structured data, where LLM-ready means prepared for a large language model to read. To pull one vendor page as markdown, she would run `/firecrawl:scrape`; for a whole site, `/firecrawl:crawl`.